**Was there a specific moment when HumanLayer decided to bet on its Claude Code workflow?**

Dexter Horthy named one in Anthropic's November 2025 article on YC startups: an all-day pairing session with Vaibhav from BoundaryML, a company from Y Combinator's W23 batch. Horthy had begun sharing HumanLayer's Claude Code workflows with close founder friends after months of refining them internally. He recalled: "Vaibhav was skeptical at first, but after we spent 7 hours shipping what would normally be 1-2 weeks of work, he was sold." Horthy said the session told him HumanLayer needed to go all in, and that he realized the workflow could work for other teams and other codebases.